Faster replies came at a price for a trivia-night question writer that runs on the Claude API: one kept change bought speed by giving something up. The write-up shows the change as a win and stays silent on the loss, so the owner approves it unaware.

In a measured latency search, where many changes are weighed on an eval, the options table reserves its last column for this. The columns are `Option | What it moves | Status | Result: seconds, quality, cost | Note`. When a lever (a candidate change) is a trade, Note says what the trade gives up. Note has a second job as well: it names the route that measured the lever. The developer fills in both for that row, so the owner reads the sacrifice and the origin of the number alongside the ratio, quality and cost per task in Result.